**Q: With the retry watchdog on, a Claude Code subagent hit the Opus weekly limit and just waited. Can I cap the wait for subagents specifically?**

Yes, on v2.1.336 or later. `CLAUDE_CODE_RETRY_WATCHDOG_MAX_SUBAGENT_MODEL_LIMIT_WAIT_MS` (no cap by default) works with `CLAUDE_CODE_RETRY_WATCHDOG` set. It is the longest time in milliseconds a subagent's request waits for a per-model weekly limit, like the Opus limit, to reset. On a Fable model it also covers the session and weekly limits. If the reset is further away than the cap, the request fails at once, unless usage credits have room or the API couldn't check them. In those cases it is retried and fails if the cap passes first. If you also set `CLAUDE_CODE_RETRY_WATCHDOG_MAX_USAGE_LIMIT_WAIT_MS`, the general usage-limit cap, the lower cap applies.